A stream handler that watches only for error events will miss the case where the Claude API declines a response partway through, because that stream shuts down like any other. Text delivered earlier can't be taken back by the API, so anything already displayed stays as it was sent. The stop reason is not reported until the stream's end, and that is where the handler learns it received a streaming refusal from a safety classifier.